**One archived value, two projects, two outcomes**

Project A carries the value `Legacy`, project B doesn't, and an owner archives `Legacy`. Sending it to A through the Claude Admin API succeeds and alters nothing, while setting it on B isn't allowed. If the whole tag key were archived, resending A's current value would still succeed, but no project could get a new value for the key and its list couldn't grow. These are the archiving rules of project tags, which are in beta.